While checking disk usage on developer laptops, an IT administrator finds folders under `~/.claude/plugins/cache/` whose last segment is sometimes `1.0.0` and sometimes a string of hex characters. She wants to know what those names mean and why some stay the same for weeks.

Each name is the version that Claude Code computed for the plugin. Claude Code computes one for every plugin it installs, and a copied marketplace plugin lands in `cache/<marketplace>/<plugin>/<version>/`. The version of each install is also recorded in `installed_plugins.json`.

That computed version is how Claude Code detects an update. Both `claude plugin update` and background auto-update compute the version again and compare it with what `installed_plugins.json` records. When the two match, the cached copy is not replaced. A folder name that hasn't changed means the installed version hasn't changed either.